Some Claude workloads run as a job that has to be complete by a certain time. What usually counts there is the elapsed time for everything to finish, measured with as much work running at once as in production. The `/claude-api latency-optimize` workflow describes this as the whole job's wall-clock time at production's concurrency, and assumes it by default for any job with a finish time.